Jonas, an infrastructure engineer, picked a specific region for one agent's model inference. Later he swapped that agent's model with an update that sent only the new model ID, and the region setting vanished. This follows from how Managed Agents, in beta on the Claude API, handles the `model` config object.

The `inference_geo` field is an optional string that sets the geographic region for model inference. It can be set in Create Agent (`POST /v1/agents`, with `managed-agents-2026-04-01` in the `anthropic-beta` header). When it is unset, requests fall through to the workspace's `default_inference_geo`.

An update replaces `model` as a whole object, so omitting `inference_geo` clears it, and the workspace default then applies. Jonas changes his update code to resend `inference_geo` alongside `id` whenever he wants the agent to keep its region.